Token passthrough, in which an MCP server forwards the access token that it received from the MCP client, is forbidden in Model Context Protocol (MCP) authorization, version 2026-07-28. The server MUST NOT pass that token through. If the MCP server makes requests to upstream APIs, it may act as an OAuth client to them. The access token that it uses at the upstream API is a separate one, issued by the upstream authorization server.